**Q: Some of our long-time Claude Desktop users signed in with Claude Console ages ago. Will they notice when we turn on `enforceConsoleSignInOrgList`?**

Some will have to sign in again. Claude Desktop versions before 3.1623.0 created a personal API key in the Console organization at sign-in, and an updated device keeps using that key until it is revoked or the user signs out. Setting `enforceConsoleSignInOrgList` to `true` also stops the device from using it. That key makes version 5.11492.0 or later refuse organizations missing from `forceLoginOrgUUID`.

Tell these users before you turn enforcement on. Their next sign-in creates no API key. The app doesn't delete the old keys, which you can revoke in Claude Console.